**Making test inputs travel the production path**

For eval results to say anything about a deployed Claude application, each test input has to pass through the code that serves real requests. Writing a fresh Claude API request inside the eval file may look like a shortcut, but that request and the production one diverge silently, and the eval ends up grading something else. The piece responsible for avoiding this is the eval runner, which must call the app's real entry point.